**Our chatbot rebuilds the system prompt on every turn with the current date and the user's plan level. We also pass thinking blocks back. OK on Claude Haiku 5.5?**

That combination needs a redesign. When an application sends thinking blocks from earlier responses back to Claude Haiku 5.5, the conversation should be append-only: each request repeats what came before, unchanged, and adds new turns at the end.

Three parts of the Messages API request should stay the same from one request to the next within a conversation:

- `system`
- `tools`
- the earlier entries in `messages`

Regenerating the system prompt each turn alters `system`, so it breaks the rule. The rule applies when both conditions hold: your code changes one of those parts mid-conversation, and it sends thinking blocks back. Your chatbot meets both.